**Q: I've spent a while measuring how many tokens our prompts take on Claude Haiku 4.5. Can I carry those counts over when we move to Claude Haiku 5.5?**

Measure them again. Anthropic tells developers moving from Claude Haiku 4.5 to Claude Haiku 5.5 to "Expect the same text to use more tokens," and lists this among the changes that can break existing code. Tokens are the units in which text is counted and billed, so counts taken on Claude Haiku 4.5 are likely to be too low. Prompts close to 100K tokens deserve a check, because Claude Haiku 5.5 charges higher rates above that size. Anthropic still puts the average running cost at around 75% less than Claude Haiku 4.5.